**I assumed Azure's MCP tooling would be split up, with a separate server for each set of tools. Does the Azure MCP Server plugin only cover one slice?**

No. According to its listing in the Claude marketplace on claude.com, the Azure MCP Server plugin offers "All Azure MCP tools in a single server." MCP stands for Model Context Protocol, the specification that the server implements to connect AI agents with Azure services. By the listing's own description, then, the Azure MCP tools come bundled together in this one server rather than in a partial selection, and the plugin can be added to Claude from that listing.